Renata's agency runs one agent for two clients, a bakery and a bike shop, and she wants each client's history view to show only its own conversations. She was about to keep a spreadsheet that maps each conversation to a client.

The Python Claude Agent SDK already groups conversations by folder. The `cwd` option of `ClaudeAgentOptions` tells the SDK which project directory a conversation belongs to. Transcripts are filed under `~/.claude/projects/<encoded-cwd>/<session-id>.jsonl`, so every call with the same `cwd` lands in the same bucket, and `list_sessions(directory=...)` reads that bucket later.

```python
from claude_agent_sdk import ClaudeAgentOptions, list_sessions

BAKERY_DIR = "/work/clients/bakery"
opts = ClaudeAgentOptions(cwd=BAKERY_DIR)  # pass to query()
bakery_sessions = list_sessions(directory=BAKERY_DIR)
```

The bike shop gets its own directory, used in the same two places. `list_sessions()` requires `claude-agent-sdk` v0.1.51 or later.